**Mixing up development and production credentials for a Zoom app**

When a Zoom Team Chat app uses credentials from the wrong environment, or credentials that are simply incorrect, authentication fails. The Zoom plugin's Team Chat troubleshooting guide, in the anthropics/knowledge-work-plugins repository, advises comparing the values in `.env` with what Zoom Marketplace shows and confirming that they are the Development set rather than the Production set. Regenerating the Client Secret is the last step, taken if needed. The error message that this advice addresses reads "Invalid client_id or client_secret".